**Limits of a `claude setup-token` token**

A token from `claude setup-token`, supplied to Claude Code as `CLAUDE_CODE_OAUTH_TOKEN`, authenticates with your claude.ai account for one year but doesn't unlock everything that account offers. It can't establish Remote Control sessions, and it can't fetch claude.ai connectors. MCP (Model Context Protocol) servers that you configure locally are unaffected and continue to work under this token.